**Where the filtered single-cell dataset and QC plots end up**

The dataset to carry into downstream analysis is `<input_basename>_filtered.h5ad`, while `<input_basename>_with_qc.h5ad` keeps the original data along with its QC annotations. Three plots sit beside them: `qc_metrics_before_filtering.png`, `qc_filtering_thresholds.png` and `qc_metrics_after_filtering.png`. By default the folder is `<input_basename>_qc_results/`, and `--output-dir` chooses a different one. These files are produced by `qc_analysis.py` from single-cell-rna-qc, a skill of the Bio-Research plugin in Anthropic's anthropics/knowledge-work-plugins repository.